**Can Anthropic restore workspace data if the customer deletes the key?**

No. When a customer deletes the encryption key that protects a Claude Platform workspace, Anthropic can't recover the protected data. An administrator cleaning up keys in AWS KMS, Google Cloud KMS, or Azure Key Vault should therefore check whether a key is attached to a workspace. Reversing the attachment first is not an option, since it can't be undone. Both limits belong to the customer-managed encryption key (CMEK) feature and apply from its attach step.